Three inputs make up the dataset that Crunchbase describes as the only one of its kind: aggregated activity from 80M users, 1,000+ public sources, and a group of 600k+ made up of data team members, VC (venture capital) partners and subject-matter experts. Crunchbase offers this combination as its answer to the question "Why Crunchbase?" The dataset stands behind Crunchbase MCP, the company's private market data listing in the Claude marketplace.